A Zoom token that lacks a needed OAuth scope is repaired by adding that scope, according to the Zoom plugin's zoom-mcp runbook. If the gap is `meeting:read:search` or `meeting:read:assets`, the runbook further tells the developer to mint a new user token; for `cloud_recording:read:list_user_recordings` and `cloud_recording:read:content` it says only to add the scope. The scope to add can be read from the brackets of the Zoom MCP error itself, for example `-32001 Invalid access token, does not contain scopes:[meeting:read:search]`.